`inference_geo` is the Claude API parameter that controls where model inference runs, and its value affects price on Claude 4.6 and later models. With `"us"`, which keeps inference on US-based infrastructure, a request costs 1.1x the standard rate for input tokens, output tokens, cache writes, and cache reads. With `"global"`, standard pricing applies. This Python SDK request to Claude Opus 5.6 is billed at 1.1x:

```python
client = anthropic.Anthropic()

response = client.messages.create(
    model="claude-opus-5-6",
    max_tokens=1024,
    inference_geo="us",
    messages=[
        {"role": "user", "content": "Summarize the key points of this document."}
    ],
)
```